**Q: Setting up Claude Platform on AWS this week. What do I get for MCP server support, and is there any header gotcha?**

You get the MCP connector, which connects Claude to remote Model Context Protocol servers, in beta for all models. It is available through both the Messages API and Managed Agents on Claude Platform on AWS.

The gotcha is the header list. Messages API requests on this platform send either `mcp-client-2026-11-21` or `mcp-client-2025-11-20` as the beta header. A third value, `mcp-client-2026-09-15`, is listed for the Claude API and for Claude Models on Google Cloud (Anthropic managed), but not for Claude Platform on AWS. If you borrow sample code written for one of those platforms, check which header it sends and swap in one of the two AWS values.